**What registry-browser does not do**

The `registry-browser` skill in Anthropic's Legal Builder Hub plugin (anthropics/claude-for-legal) states three limits. It installs nothing: "It browses. skill-installer installs." It does not rate or review skills; it shows the `SKILL.md` file that defines a skill, and the user judges. Its search does not cover the whole internet and reaches only the watched registries, the skill collections on the user's watchlist.